Ingrid, a platform engineer, provisions connections to her company's MCP servers with a Go tool. The tool creates each connection, throws away the response and looks up details later. She is upgrading the SDK and reviewing what that habit would miss.

The feature is MCP tunnels, which the Anthropic Go SDK first supported in version 1.58.0 (2026-07-16). Version 1.77.0 (2026-09-30) made two changes to the MCP tunnels beta:

- It added a read-only `transport` object to `Tunnel`.
- It returned the one-time relay `token` in the create response.

Because the relay `token` is one-time and comes with the create response, Ingrid's tool should capture it when the tunnel is created instead of discarding that response. The `transport` object is for reading only, so her tool can display or log it but does not set it. Both changes were made while the feature was in beta.